Spreading Claude traffic over several platforms, and switching from one to another on failure, is allowed. An application might run on Amazon Bedrock, where AWS manages rate limits and quotas, and fail over to a platform whose limits and quotas Anthropic manages. Claude Platform on AWS fits that role, with a capacity pool separate from Bedrock's and from the first-party Claude API's.